Splitting the schema notes by department was the easy part for a weather-data vendor's developer. The open question is what to leave in the top-level file, and how Claude should find one metric, such as customers' API call volume, inside a long file.

In an Agent Skill organized by domain, `SKILL.md` (the file Claude reads when the Skill becomes relevant) serves as overview and navigation. An "Available datasets" list links each domain's reference file, and a "Quick search" section can supply grep commands for locating specific metrics. This excerpt comes from Anthropic's BigQuery example:

````markdown
## Available datasets

**Finance**: Revenue, ARR, billing → See [reference/finance.md](reference/finance.md)
**Product**: API usage, features, adoption → See [reference/product.md](reference/product.md)

## Quick search

Find specific metrics using grep:

```bash
grep -i "revenue" reference/finance.md
grep -i "api usage" reference/product.md
```
````

The full example lists Sales and Marketing the same way. For call volume, the list points to `reference/product.md` and the second command finds the matching lines.